**Keeping PHI away from ineligible Claude API features**

Once HIPAA readiness is enabled, the organization itself has to keep protected health information (PHI) out of ineligible Claude API features. The API refuses some of them with a `400` error, but enforcement isn't dependable, and a request using an ineligible feature can go through. Before routing PHI anywhere, look up the feature in the eligibility tables and avoid any whose HIPAA column reads "No".